Enterprise Data Controls are included in the application for Enterprise Frontier Safeguards (EFS, in beta) when a company applies on Claude Platform, so one submission in Anthropic's Verification Portal covers both. The same application can reach a third item. If the organization already has Legacy zero data retention (Legacy ZDR), it also covers a data retention exemption for Covered Models, meaning the models that require data retention.